Picture a deploy tool that your code cuts off, followed by the agent requesting the same deploy once more. That sequence can occur in Claude Managed Agents with async tools (beta), so a second call has to be safe to handle. The cutoff itself comes from the client too: for every call that its code answers, the client should define a per-call time limit of its own.